Datasite is a plugin listed in the Claude marketplace. It connects Claude to the user's Datasite virtual data room, which the listing describes as a secure workspace where mergers and acquisitions (M&A) deals are facilitated. The listing sums up the plugin's purpose in one line, "Manage your M&A data room from Claude," and offers an "Add to Claude" link.